**`claude plugin install` asks me to approve some command before it continues. How do I handle that in an unattended script?**

Pass `--yes`. Some Claude Code plugins install by running a command that their marketplace names, which is called a `command` source. For those plugins, `claude plugin install` displays the command and asks you to accept it before it runs. A script has no one to answer that prompt, so the flag accepts on your behalf:

```bash
claude plugin install <name>@<marketplace> --yes
```

Substitute the plugin's name and its marketplace's name. To read the command before scripting it, run the install by hand without `--yes`, and it's shown to you first.